Avoiding an API lookup of user information is how the Claude Code GitHub Action fixes its "403 Resource not accessible by integration" error. The bot's identity comes from two inputs instead, both preset to Claude's bot credentials, so a workflow using the default claude[bot] can stay minimal:

```yaml
- uses: anthropics/claude-code-action@v1
  with:
    anthropic_api_key: ${{ secrets.ANTHROPIC_API_KEY }}
    # bot_id and bot_name have sensible defaults, no need to specify
```

Anyone running a custom bot must fill in the pair, giving the bot's GitHub user ID as `bot_id` and the bot's username as `bot_name`.